OpenTelemetry logging for Cowork and Claude Code carries user prompts and assistant responses subject to its content-capture settings, but tool detail is reduced: tool inputs arrive as truncated summaries, and tool results as metadata such as size and success. Claude Code can additionally capture result content through an optional, size-capped setting. Compliance API transcripts for Claude Enterprise, whether local or remote, include prompts and responses and keep each tool input and each text entry of a tool result up to 10,000 bytes by default, or up to about 1 MiB on request.